Running a Python sandbox or a search crawler is infrastructure work that a Claude Platform developer can skip. Anthropic hosts these capabilities and runs them itself; the developer only lists the one they want in the `tools` array when calling `messages.create`. Tools that work this way are called server tools. This request in the Anthropic Python SDK gets a sandbox without the application implementing or hosting one:

```python
import anthropic

client = anthropic.Anthropic()

response = client.messages.create(
    model="claude-opus-5",
    max_tokens=1024,
    tools=[{"type": "code_execution_20260120", "name": "code_execution"}],
    messages=[{"role": "user", "content": "Calculate the mean of [1, 2, 3, 4, 5]"}],
)
```